Rearranging a Dropbox account from inside Claude comes down to creating content, copying it, and moving it between folders. Because such work can run as asynchronous jobs, the feature includes async job-status checks on those jobs. This folder-organizing ability belongs to the Dropbox plugin for Claude, which is listed in the Claude plugin marketplace and connects Claude to the user's Dropbox account.